**Q: I need to write up a table so my teammates can use it. Does the data plugin offer a template, and what goes at the top?**

The `/explore-data` skill, in the data analyst plugin of Anthropic's knowledge-work-plugins repository, includes a Markdown schema documentation template for documenting a dataset for team use. It opens with six header fields: Description, Grain, Primary Key, Row Count, Update Frequency and Owner. Grain states what one row represents, Row Count is approximate and carries a date, and Owner is the team or person responsible.

```markdown
## Table: [schema.table_name]

**Description**: [What this table represents]
**Grain**: [One row per...]
**Primary Key**: [column(s)]
**Row Count**: [approximate, with date]
**Update Frequency**: [real-time / hourly / daily / weekly]
**Owner**: [team or person responsible]
```